`schema_enforcement_failed` is a stop reason, a value of the `stop_reason` field in a Claude API response, associated with structured outputs (output constrained to a JSON schema). Earlier models don't return it. That group consists of Claude Mythos Preview and every model with a version number of 5.5 or lower, such as Claude Haiku 5.5 and Claude Fable 5.2. Its absence is one of the ways their structured outputs responses differ from those of later models.